**`claude-opus-5-6` with adaptive thinking, summarized display and high effort**

`claude-opus-5-6` is the Claude API model ID for Claude Opus 5.6. The TypeScript call below asks it for adaptive thinking, opts in to thinking text with `display: "summarized"`, and raises effort from the model's `medium` default to `high`.

```typescript
const response = await client.messages.create({
  model: "claude-opus-5-6",
  max_tokens: 16000,
  thinking: { type: "adaptive", display: "summarized" },
  output_config: { effort: "high" },
  messages: [{ role: "user", content: "What is 27 * 453?" }],
});
```

Without the `display` key, Claude Opus 5.6 returns empty thinking text.